**`gatewayInternalNetworks` in Claude Code**

`gatewayInternalNetworks` declares the public IPv4 blocks from which an organization numbers its internal network, so that `/login` will accept a cloud gateway located there. The setting requires Claude Code v2.1.268 or later and belongs in a managed source on the machine. By default it is unset, and in that state `/login` connects to any gateway on a private address and to nothing else.